Fallback credit lists two conflicts. The feature is a Claude Messages API beta where a refusal returns a token that makes a retry on another model cheaper. First, the retry carrying that token can't set `fallbacks`. Second, batch processing stays out entirely: it returns no tokens and redeems none. A valid retry is therefore a non-batch request without `fallbacks`, as in Python:

```python
client.beta.messages.create(
    model="claude-opus-4-8",
    max_tokens=1024,
    cache_control={"type": "ephemeral"},
    messages=messages,
    fallback_credit_token=token,
    betas=["fallback-credit-2026-07-01"],
)
```